After marking a league rulebook for reuse, the developer of a youth-soccer referee helper notices that the first question of each session now costs more than it did before, and suspects a billing bug.

That is how prompt caching is priced on the Claude API. Writing content to the cache costs more than sending it as normal input, and the premium depends on the entry's lifetime (TTL). A 5-minute write runs 25 percent above the base input token price. A 1-hour write costs 2x the base price. A rulebook that costs 100 units as plain input therefore costs 125 or 200 units to write.

Savings arrive on later questions, since cache hits cost a fraction of the base input price. The multiplier is set per model, so no single read price covers every model. The developer should look up the read multiplier for the specific model the helper calls.